Three turns of thinking and 15,000 input tokens removed: the Claude API expresses that outcome as `{"type": "clear_thinking_20251015", "cleared_thinking_turns": 3, "cleared_input_tokens": 15000}`. Thinking block clearing is a context editing strategy in beta that drops thinking blocks from earlier assistant turns on the server. An application that wants these figures looks for the object whose `type` is `clear_thinking_20251015` in the response array `context_management.applied_edits`.